**Q: For DCF revenue, my understanding is that Anthropic's initiating-coverage skill lets you build either from market size or from units sold. Correct?**

Yes, and it allows a blend as well. The skill's valuation reference, in the equity-research plugin of Anthropic's financial-services repository, projects revenue 5-10 years out for a discounted cash flow (DCF) model. A top-down build goes from market size (TAM, the total addressable market) to market share to revenue. A bottom-up build multiplies units sold by price per unit. A hybrid combines multiple drivers.

The key considerations it lists are management guidance and historical growth, industry growth rates and market trends, competitive dynamics and market share evolution, product pipeline and new market opportunities, and macroeconomic factors.